**Q: I heard Anthropic emails you your data when a personal Claude account closes, so I don't need to bother exporting first, right?**

Export first anyway. An export is emailed when a personal Claude account closes, but it may be incomplete: some newer chats, or the messages in them, can be missing. The safer route is to request your own export while the account is still open. Go to Settings > Privacy on the Claude web app or Claude Desktop, click "Export data", and download the file right away, since the emailed link expires 24 hours after it's created.